**Get Cost Over Time (Claude API Cost Report)**

Get Cost Over Time is an operation in the Cost Report group of the Claude API's beta organization analytics reference. It returns cost in USD over time across a date range. The operation uses the HTTP GET method on this path:

```
GET /v1/organizations/analytics/cost_report
```

Anthropic's documentation on platform.claude.com labels the operation "[Legacy]" at the start of its description.